**If I report a task as finished during an expansion update, Claude should notice that other tasks were waiting on it. Correct?**

Correct. The `expansion-update` skill, from the employment-legal plugin in Anthropic's claude-for-legal repository, builds that check into the step where Claude applies your updates to the tracker file, which records the items of an international expansion project. For every item newly marked `done`, Claude is told to check whether it unblocks other items and to flag those as now actionable.

The check is triggered by items that become `done` in this round of updates. Suppose you report that a decision has been made and that item closes: any tracker items its completion unblocks are called out so you can see they are ready to be worked on.